The 1M-token context window for Claude Opus 4.6 and Claude Sonnet 4.6 became generally available on the Claude Platform, Anthropic announced. A context window is the amount of material, measured in tokens, that a model can work with in a single request. With this release both models include the full million-token window at standard pricing, and Anthropic charges no long-context premium for using the upper part of it.